Performance Agents are specialized agents that JAKALA runs as a network on each major client account. They cover search and shopping, programmatic, social platforms, creative-asset diagnostics, and incrementality reads. According to Anthropic's case study, every agent connects via MCP to the client's ad accounts and to JAKALA's geo-intelligence engine, reasons across the combined data, flags anomalies, and proposes specific actions. A human pod handles review, approval, and execution. "The agents do not replace planners," said JAKALA's Amedeo Guffanti. "They turn every planner into a senior planner."